The Expedia plugin is a listing in the Claude marketplace that lets people plan a trip without leaving Claude. It searches flights and hotels and returns real-time prices and availability for both. Its marketplace tagline reads "Plan travel: search flights and hotels with real-time prices and maps." The plugin is currently available for travelers in the US.